**Briefing for administrators: Claude in a Tines 3B tenant**

The Tines 3B connector for Claude covers administration and reporting as well as workflow building. This briefing summarizes those parts.

**Whose authority Claude uses.** Sign-in happens over OAuth with the user's own 3B account. Whatever Claude does in the tenant, it does with that user's permissions, in the spaces that user can access.

**What Claude can manage.** Users, roles, and service accounts can all be managed in conversation. The administrative tools include:

- Roles: `create_role`, `delete_role`
- Users and groups: `create_user_group`, `delete_user_group`, `deactivate_user`
- Service accounts: `create_service_account`, `create_service_account_federation`, `delete_service_account_federation`
- OIDC providers: `delete_oidc_provider`

**What Claude can report.** Usage and dependency reports are available on request. Reporting tools include `get_billable_usage_report`, `get_dependencies_report`, `get_connectors_report`, and `get_ai_report`.

**When Claude asks first.** The connector flags any action that changes or deletes data, and Claude asks the user before carrying it out. Read-only tools are handled more lightly and can run with no per-call confirmation. In practice an administrator should expect a question from Claude before a role or user group is deleted, whereas a request that only reads information can go ahead without a prompt for each call.